**How to stop re-explaining your work to Claude**

Repeating the same account of your work, goals and preferences in each chat is avoidable. Tell Claude that you want it to have this context without being told every time, and begin by requesting several choices, such as three, for where the material could be stored. Talk through any questions until Claude has finished the setup. Do not aim for a perfect layout, since later changes are very easy to make. What you end up with is a folder structure that Claude can both read and write.